**Saying what the client can handle, every time**

An engineer porting a chat application's Model Context Protocol (MCP) client has it announce its optional features once, on connecting, and then send bare requests. Behind a load balancer, a later request can land on a server instance that never saw the announcement.

SEP-2575 ("Make MCP Stateless", created 2025-06-18) addresses this with per-request client capabilities. Capabilities are no longer negotiated once at initialization. A client MUST specify them on every request, so the server knows which optional features the client can handle for that specific transaction. They travel in the request's `_meta` metadata object under this required field:

```ts
"io.modelcontextprotocol/clientCapabilities": ClientCapabilities;
```

The engineer moves the declaration out of the connection code and into the function that builds each request. The proposal has Final status and is a historical record, so later changes appear only in the current MCP specification and changelog.